Suppose your applications currently use keys and workspaces from a first-party Anthropic organization, and you've tuned its Claude Console settings. After you sign up through the AWS Console, none of those items appear in the organization that sign-up provisions. You set up workspaces again there and change how your applications authenticate, adopting the method that Claude Platform on AWS uses.